More access than you intended, granted with no warning, is the risk of upgrading self-hosted Claude Managed Agents servers to 0.20.0 ahead of a custom authorization service that stands in for the built-in roles. There are two ways it happens. Renamed actions slip past deny rules that list only the old name, and pattern rules can match differently now that some actions are renamed or split. A blanket allow on `list` actions, for example, exposes people's memories to one another. Update this service, known as a policy engine, first.